**One agent, three deployment tiers: hosting the claude-cookbooks research agent**

Anthropic's claude-cookbooks repository contains recipes for building agents with the Claude Agent SDK. Its `claude_agent_sdk/hosting/` directory takes the research agent from the notebook `00_The_one_liner_research_agent.ipynb` and deploys it in three ways, which it calls tiers. The companion notebook `07_Hosting_the_agent.ipynb` provides the full narrative.

Tier 1, in `docker/`, runs the agent with local Docker or docker-compose. Tier 2, in `modal/`, runs it in a Modal Sandbox. Tier 3, in `kubernetes/`, gives each session its own pod on a Kubernetes cluster that you operate.

Moving between tiers does not change the agent, the container image or the HTTP interface. All three are the same everywhere, and only the operational machinery around the container differs. One interface contract describes what the image exposes. Every tier conforms to it, and the Kubernetes gateway routes against it.

Inside the shared image there are two execution paths. The file `server.py` is a FastAPI server that streams with SSE (server-sent events), and the README labels it the hybrid path. The file `run_once.py` is the ephemeral path: it takes one prompt, prints the result and exits. A script named `entrypoint.sh` dispatches between an ephemeral run and starting the server.

The two paths end differently. An ephemeral run exits after printing its result, whereas the server does not self-terminate. Killing idle containers is the responsibility of the orchestrator, meaning the system that manages the containers from outside.